**`APIStatusError` methods in the Anthropic Ruby SDK**

`APIStatusError` in the Anthropic Ruby SDK gained three instance methods in version 2.5.0, released on 2026-11-04: `#api_message`, `#error_code` and `#details`. On an `APIStatusError` held in a variable named `error`, they are called like this:

```ruby
error.api_message
error.error_code
error.details
```

Alongside those methods, the client received error classes for HTTP statuses and for API error codes. On the API side, 2.5.0 added error details types and new error type values.